A workshop facilitator's note-taking app for Zoom saves everything under the meeting's identifier. When attendees are sent off into small groups, the app finds no notes for them. The breakout room guide in the Zoom plugin, a partner-built Claude plugin in anthropics/knowledge-work-plugins, explains the cause: when a meeting uses breakout rooms, each room gets its own meeting UUID, the unique identifier string that the app uses as a key. A lookup made inside a breakout room therefore uses a different key from the one in the main room.

According to the guide, a Zoom App needs to handle room transitions. It does so by listening for the `onBreakoutRoomChange` event and reading the new UUID with `zoomSdk.getMeetingUUID()`. Syncing state between rooms is optional, and the facilitator needs it only if notes should be shared among rooms.